`workdir` is the argument of the Python `EnvironmentWorker` that sets the working directory of a self-hosted Claude Managed Agents (beta) worker. The directory has to be there before the worker starts. On a new host, create it first and grant write access to the user that runs the worker. On macOS, `/workspace` can't be created, so use the full path of `~/workspace`.

```python
worker = EnvironmentWorker(
    client,
    environment_id=environment_id,
    environment_key=environment_key,
    workdir="/workspace",
)
```